`waypoints/03_protocol_intervention.md` is the file that Step 3 (Clinical Protocol Intervention Details) of Anthropic's clinical-trial-protocol skill tells Claude to create. It is a new file, and it holds only protocol Sections 6-7: Section 6 on the study intervention and Section 7 on intervention discontinuation and participant discontinuation or withdrawal. Its expected length is about 1,200 lines. Claude generates Section 6, generates Section 7, writes both to the file and confirms that creation succeeded.